A deployed Claude model is the extra prerequisite that Azure has for linking in Anthropic's Verification Portal. The model has to be deployed in Microsoft Foundry, and the deployment has to be in the same Azure subscription that you plan to link. It must already be in place before you start the link.